**`NUDGE_TURN` and the executor's natural call timing**

`NUDGE_TURN`, a constant in Anthropic's example loop for the Claude API's beta advisor tool, sets the assistant turn before which the executor model is reminded to consult the stronger advisor model. The reminder can trigger a call before the executor has read the problem or gathered context, and that call can displace a better-timed one. Measure when your executor first calls the advisor before adding the nudge. If it already calls reliably, typically starting at turn N, set `NUDGE_TURN` greater than N.